In the worker-classification skill of Anthropic's employment-legal plugin, the intake group called "The work" holds four questions about a proposed engagement. Claude is to ask what the person will actually do day-to-day, whether the work is part of the company's core business or peripheral to it, whether it is a defined project with a clear end or ongoing indefinite work, and how specialized the skill is. The skill illustrates the core-or-peripheral question with a software engineer at a software company (core) and an IT contractor at a law firm (more peripheral).